**`skill_name_taken`**

`skill_name_taken` is an HTTP 409 error code from the Plugins API's Create Plugin endpoint, `POST /v1/organizations/plugins`. It applies to a Plugin going into the organization's library marketplace, and means that one of the Plugin's skills has the name of an organization skill that the Plugins API does not list. `details.skill_name` holds the conflicting name. Either rename the skill in the Plugin or remove the organization skill in claude.ai. The Plugins API is for Claude Enterprise organizations only; Claude Platform (Claude Console) organizations and organizations with HIPAA readiness enabled do not have it.